Suppose an agent in Claude Managed Agents calls `bash` with the input `{"command": "rm -rf /workspace/reports"}`, and the server, evaluating the call under the `auto` policy, considers it too risky and refuses it. The tool does not run. The resulting `agent.tool_use` event has top-level `evaluated_permission: "deny"`, and its `evaluation` identifies the cause with the reason code `high_risk`:

```json
{"type": "auto", "evaluated_permission": {"type": "deny", "reason_code": "high_risk"}}
```